**Claude's hosted browser: published addresses**

Claude's hosted browser, which runs on Anthropic's side, has its own published set of IP addresses. They appear at claude.com/.well-known/sail, under the entry called `Claude-Agent`. The addresses in that entry can change over time, so a copy saved earlier may no longer match the ones that the hosted browser currently uses to reach websites.